Eligibility for zero data retention doesn't imply eligibility for HIPAA readiness, and one Claude Messages API beta shows it. Sending `thinking-display-titles-2026-12-01` from a HIPAA-enabled organization triggers a 400 error on any request, and the fix has two parts: remove that header and pick a display value that isn't `"titles"`. The same feature does qualify for zero data retention, subject to restrictions on Covered Models. It is thinking titles, which streams short lines about what Claude is working on.